**What does "one lever per round, frozen arm" mean in a Claude cost search?**

A lever is one axis you can change, such as the model, the effort level or the prompt. The rule is to move exactly one of those axes in each round and keep the rest of the arm (the configuration under test) frozen.

The purpose is attribution. Suppose a round cuts effort and also rewrites the system prompt, and cost falls while the score dips. Nothing in that result tells you which change saved the money or which one cost the points. With a single axis moving, a win or a regression traces to one specific change. After any model or effort change, also re-check prompt-cache health, because a broken cache can look like model behavior.